A PDF form with no fillable fields gets its data as text annotations, placed where Claude visually determines they should go. The research-agent pdf skill (anthropics/claude-agent-sdk-demos) makes four steps mandatory so that the form is completed accurately. Page PNGs and field bounding boxes come first, followed by a JSON file of field information and validation images that display the boxes. The boxes are then validated and finally used to fill the form. FORMS.md sets out this procedure under the heading "Non-fillable fields".